Google Cloud customers can continue a paused Claude turn on either offering, Claude Models on Google Cloud (Google managed) or Claude Models on Google Cloud (Anthropic managed). Microsoft Foundry customers can do the same, and so can developers who call the Claude API directly. Those four make up the non-AWS platforms for Resumable Messages, and every one of them offers it as a beta feature.